**Q: Since tools get registered inside `createServer()` in MCP TypeScript SDK v2, my connection pool and cache should be created in there too, shouldn't they?**

They shouldn't. The Node/TypeScript v2 guide in Anthropic's mcp-builder skill advises keeping the `createServer()` factory cheap. API clients, connection pools, caches and configuration are created once at module scope, meaning at the top level of the file, and the factory's code closes over them.

The distinction matters because `createMcpHandler(createServer)` calls the factory once per HTTP request, so anything built inside it is built again each time. What stays inside is the new `McpServer` and the registration of its tools, resources and prompts.